A museum audio-tour app is busiest at opening time, so its developer wants Claude's long exhibit guide cached before the first visitor asks anything. The plan is to tuck a request that produces no output into the nightly background job at half price.

That request is cache pre-warming: a call with `max_tokens: 0` that writes a prompt cache entry for a follow-up request to use. The Message Batches API doesn't support it. Each batched request needs `max_tokens` of at least `1`, and `max_tokens: 0` returns a validation error. The reason is timing: an ephemeral cache entry written during batch processing would likely expire before the follow-up request runs.

The developer takes the pre-warming request out of the batch and confirms that every request left in it sets `max_tokens` to `1` or more.